A request that combines creating a Zoom meeting, receiving webhooks and refreshing OAuth tokens passes through four skills in the partner-built Zoom plugin for Claude. Classification of the request comes first, and `zoom-general` does it. Token brokerage and refresh control then go to `zoom-oauth`. Creating the meeting itself belongs to `zoom-rest-api`, and receiving real-time updates is the job of `zoom-webhooks`, the last link in the chain set out by the plugin's orchestration guide.